The `"anthropic"` value in Claude Code's `allowedProviders` list covers a Cowork session running directly on the user's machine when Desktop is signed in to claude.ai. If an MDM policy or managed settings file omits `"anthropic"` from the list, that Cowork session is refused. If the list includes it, sessions sent to Anthropic directly are allowed as well. This matters to admins who set the list to `["customEndpoint"]` to keep local sessions on an LLM gateway, which requires Claude Code v2.1.285 or later.